**`resource` in `inferenceGatewayOidc`**

`resource` is a string in the Claude Desktop on 3P `inferenceGatewayOidc` object that gives the access-token audience of the gateway or proxy, as an https URL or an AD FS relying-party identifier. Use it only with `bearerTokenType` set to `access_token`, and only if your identity provider supports RFC 8707. Leave it unset for Entra ID. Users must sign in again after the value changes. The parent key is deprecated but keeps working.

```json
"bearerTokenType": "access_token",
"resource": "https://<gateway-host>"
```